**We signed our first customer who wants EFS. Our Google Cloud project is enrolled, so what's the per-customer checklist?**

Four steps, in order, for Enterprise Frontier Safeguards (EFS, beta) on Claude Models on Google Cloud (Google managed):

1. Download Anthropic's eligibility list and match the end customer against it.
2. Create their user profile and mark it as eligible.
3. Retrieve the profile and confirm that `programs.efs.status` is `active`.
4. Send a test request, and check that it reaches your bucket before real traffic.

This sequence fits a new end customer who uses your product and your bucket. Onboarding changes for special cases, such as a customer who already has a user profile, buys API access from you, serves Claude to their own customers, or needs their own bucket.